**Two of my Zoom Rivet modules seem to be stepping on each other, and I suspect they share a port. Is that plausible? My Lambda version is acting up as well.**

Duplicate ports are one of the two named causes. The fast decision tree in the Rivet SDK preflight runbook, from the partner-built Zoom plugin in Anthropic's `anthropics/knowledge-work-plugins` repository, says multi-module collisions point to duplicate ports or to shared env keys that are incorrectly mapped. If the ports turn out to differ, review how the environment keys map to each `@zoom/rivet` module.

Lambda flow issues have their own branch in the tree. They point to a receiver type mismatch or a missing `webhooksSecretToken`, the credential for webhook verification.